**We've used Westlaw for years. Can a topic brief from the legal plugin stand in for it when I need current case law?**

It can't. Topic briefs from the `/brief` skill in Anthropic's legal plugin (GitHub repository anthropics/knowledge-work-plugins) only synthesize what is available in your connected sources, such as internal memos, email and chat. They do not substitute for formal legal research.

When a topic requires current legal authority or case law, the skill tells Claude to recommend that you consult a legal research platform, naming Westlaw and Lexis as examples, or outside counsel. Claude is also told to always note the limitations of the sources it searched when you run `/brief topic [query]`.